A company resells Claude API access to an engineering firm. Partway through long design reviews, answers sometimes stop building on reasoning from earlier turns. The developer finds that one of two gateway routes labels requests with the customer and the other doesn't.

The label is the ID of a user profile, which identifies an end customer's traffic. This customer buys API access, so its profile has `access_type` set to `passthrough`. When a conversation moves between a `passthrough` ID and a different ID, or no ID, the API can drop earlier thinking blocks, treating them like blocks from another account. The reply is then produced without that reasoning. The fix is to send one ID on every turn, set in a shared place. In the Python SDK:

```python
message = client.messages.create(
    model="claude-opus-5-6",
    max_tokens=1024,
    messages=messages,
    user_profile_id=profile_id,
)
```

Here `profile_id` comes from the reseller's own customer record.